A master's student in economics inherits an analysis script that crashes partway through. She needs it fixed, and she also needs to understand the fix well enough to defend her results.

Claude Code, which Anthropic lists among its products for higher education, lets users write and debug research code directly in a terminal or an IDE (an integrated development environment, the editor in which code is written). She can therefore work on the script where it already lives.

Claude works through analysis scripts, data pipelines, and computational problems while explaining its reasoning, and that explanation addresses her second need. Anthropic says that in courses across disciplines, students get a collaborator to build understanding.